For her language-practice chat partner, which streams Claude's replies, a developer wrote a safeguard into the test script: give up on a conversation if no data arrives for a while. One evening a single conversation held a worker slot for hours, and the safeguard never fired.

An inactivity timer is the wrong tool here. A hung streaming connection can emit keepalives indefinitely, so a timer that resets whenever data arrives may never expire. An eval runner for a Claude API app needs a hard per-case wall-clock ceiling, a limit on total elapsed time that ignores whether the stream looks alive. Only that kind of ceiling reliably reclaims the slot. When it fires, the runner fails the case and records a timeout rather than a zero. The ceiling also stops further retries, though the underlying request cannot be aborted and may keep running in the background.